**Which value to pin in a verifier's config**

An engineer at an online tutoring service is writing a small program that confirms nobody edited the company's history of Access Transparency events. She wants a fixed value in her configuration that identifies today's signing key.

Her program checks checkpoints, the signed summaries of the Access Transparency transparency log (beta, served by the Compliance API). The key Anthropic lists as the current signing key is:

| Property | Value |
| --- | --- |
| Algorithm | `ecdsa_p256_sha256` |
| Key hash | `1dff5fe4` |
| SHA-256 fingerprint | `1dff5fe420d49743fe444a04fc17f818eea856699dec2ebbc24df15602c74a58` |
| Signing since | 2026-08-17 |

The full fingerprint is the value to pin. The key hash is just its first 4 bytes: it matches a signature line to a key and is not an identity. She compares the pinned value with the SHA-256 of the key's DER `SubjectPublicKeyInfo`.